Customizing a plugin in Claude rewrites the plugin's skills with a team's own tools, standards, and reference material. A plugin is a package of skills and connectors for a role, and the skills in Anthropic's pre-built plugins start out as generic templates. After customization, the same skills produce work that matches how the team does it. If none of the pre-built plugins covers a workflow, you can build a plugin from scratch instead.